# How to set up a Claude scheduled task by hand

Scheduled tasks in Claude Cowork, available on paid plans, let Claude repeat a piece of work at a set frequency. These steps create one by filling in each detail yourself.

1. Open **Scheduled**, found in the left sidebar or under **Explore**. If it doesn't appear, visit claude.ai/scheduled-task.
2. Choose **New task > Set up manually**.
3. Give the task a name.
4. Write the prompt that describes what the task does.
5. Pick the approval mode, which governs whether Claude asks before acting.
6. Set the frequency, for example hourly, daily, weekly, on weekdays, or manually.
7. Optionally choose a model and a folder for Claude to work in.
8. Save the task.

**About the folder field.** Selecting a folder switches on **Require this computer**. From then on the task runs only while your computer is awake with Claude Desktop open. When Claude Desktop doesn't show that option, an admin has to turn on **Computer access**.

**About the approval field.** Some tasks can use **Skip all approvals**. The name has one exception: Claude still asks before it uses a connector tool you have set to **Always ask**. For most other actions it goes ahead without pausing, and no automatic check reviews those actions.

**Before you save.** Nobody watches a scheduled run. Leave these kinds of work off the schedule: access to sensitive files, messages sent on your behalf, purchases, and any other action that would be difficult to undo.